A concert ticketing site has a TypeScript backend on AWS. One developer wants to add a feature that drafts event blurbs with Claude, billed through AWS, and has begun wrapping raw HTTP calls by hand.

The TypeScript package `@anthropic-ai/bedrock-sdk` exports `AnthropicBedrockMantle`, a client for Claude in Amazon Bedrock on the `bedrock-mantle` endpoint. It takes the same request shape as the Claude API. He installs it with `npm install @anthropic-ai/bedrock-sdk` and replaces his wrapper:

```typescript
import { AnthropicBedrockMantle } from "@anthropic-ai/bedrock-sdk";

const client = new AnthropicBedrockMantle({
  awsRegion: "us-east-1"
});

const message = await client.messages.create({
  model: "anthropic.claude-opus-5-5",
  max_tokens: 1024,
  messages: [{ role: "user", content: "Write a blurb for a jazz night." }]
});

const textBlock = message.content.find((block) => block.type === "text");
if (textBlock) {
  console.log(textBlock.text);
}
```

The client option `awsRegion` is camel case, while the request field `max_tokens` keeps its underscore.